"IAM actions for Claude Platform on AWS" is the reference page that lists eight further actions needed for Enterprise Frontier Safeguards (beta) setup. They apply to part 1, adding cloud resources, and part 2, turning on EFS for a workspace. The actions are `AssumeConsole`, `CreateWorkspace`, `ListWorkspaces`, `GetWorkspace`, `UpdateWorkspace`, `RegisterKey`, `ListKeys` and `GetKey`. They come in addition to the storage actions such as `RegisterAccountExternalStorage`.